**Q: The employment-legal plugin drafted a short summary of our investigation. My understanding is that even a summary can put privilege at risk if I cc HR or pass it to the business lead. Is that what the skill says?**

That is its warning. The internal-investigation skill in Anthropic's claude-for-legal repository says that its log entries, memo drafts, audience summaries and document notes all inherit the privilege and confidentiality status of the underlying investigation. Distribution beyond the privilege circle can waive privilege over the entire investigation. It gives three examples: forwarding to non-attorneys outside the investigation team, cc'ing HR without scoping, and handing files to the business side. Its guidance is to store the files where privileged materials live, label them per the work-product header, and make every distribution decision deliberately.